A guitar teacher's one-on-one lesson app runs in the browser, and the freelancer who maintains it wants video to stream directly between teacher and student, with high definition available so finger positions are visible. The app uses the Zoom Video SDK for Web, and the setting she needs is WebRTC mode. The video-sdk/web skill in the Zoom plugin, a partner-built entry in Anthropic's knowledge-work-plugins repository, describes this mode as direct peer-to-peer streaming with HD video support. It is enabled at initialization, in the options object passed as the third argument to `client.init`:

```javascript
await client.init('en-US', 'Global', {
  patchJsMedia: true,
  webrtc: true  // Enable WebRTC mode
});
```

Here `client` comes from `ZoomVideo.createClient()`. In the skill's lifecycle order, `init` runs before `client.join`, so the mode is chosen before the lesson session is joined.